A shipping broker's parser crashes on one Claude Enterprise project. The developer assumed that every session fetched for a project would carry the same product label, and now some rows have a different label or none.

With the `project_ids[]` filter on `GET /v1/compliance/apps/sessions/remote`, the Compliance API returns more than sessions marked `claude_projects`. For a project in the new projects experience, results include scheduled task runs that take place in the project conversation or a thread. They can also include scheduled task runs that have their own session, if those started on or after November 24, 2026. Most sessions that moved in from a classic project come back too.

Separate-session runs and moved sessions keep their own `product_surface`, such as `cowork_remote`, or `null` for a run of a Claude Code scheduled task. The parser should accept `null` and pass through values that it doesn't recognize.